**From 340 MB to about 75 MB**

About 75 MB, down from 340 MB, is the Linux x64 download size of Claude Code's native binary after zstd compression was applied for native installs and auto-updates. A second saving concerns memory: roughly 40–70 MB less per session, because native builds no longer keep the whole bundle resident and load code on demand. Both improvements were part of Claude Code 2.1.243.